Priya is building a Linux training app in which an instructor shows slides to a class. She needs a button that turns the instructor's screen on and off for viewers, and she wonders whether the same object can fetch a student's screen.

In the Zoom Video SDK for Linux, the Share Helper (`IZoomVideoSDKShareHelper`) handles the first job only. The singleton-hierarchy guide in the partner-built Zoom plugin's video-sdk skill (anthropics/knowledge-work-plugins) explains that feature helpers control your own streams, not other users' streams. Here `video_sdk_obj` is the SDK object returned by `CreateZoomVideoSDKObj()`:

```cpp
IZoomVideoSDKShareHelper* share = video_sdk_obj->getShareHelper();
share->startShare();
share->stopShare();
bool isSharing = share->isSharingOut();
```

`isSharingOut()` tells Priya whether she is currently sharing, so the button can show the right state. To receive a student's share, she subscribes to that user's `GetSharePipe()`, the raw-data pipe that belongs to the user object.